**Q: If my lesson uses a political cartoon, it'll be printed on the student handout along with the text documents, won't it?**

It won't. Anthropic's `k12-lesson-plan-creation` skill treats an image, political cartoon, photograph or copyrighted text as something it cannot reproduce. Such an item is named only in the lesson plan, with its title, citation and where to find it, and it is not represented on the student page. Reproducible documents work differently. Each gets its own key in the social studies `lesson.json`, `shared.source_a` or `shared.source_b`, as a `source_card` block with title, author, date, origin and excerpt. A public-domain excerpt, sized to the analysis students will do, is reproduced when the text is pre-1929 or government text.